**Something was archived, and tagging now fails**

What got archived decides which `400` error a project tags request receives from the Claude Admin API (beta). An archived value on a key restricted to its list needs an owner to restore it, and the code is `tag_value_not_on_list`, which also covers values that simply haven't been added. An archived value on a key that accepts any value calls for picking a different value, and the code is `tag_value_archived`. When the whole key is archived, the response says `tag_key_archived`.